After a nurse reports that her supervisor harassed her, the hospital's employment attorney has to plan whom to talk to and which records to request.

Anthropic's claude-for-legal repository offers a starting plan in the employment-legal plugin. For harassment, discrimination or retaliation matters, the internal-investigation skill has Claude generate its HR sources checklist. That checklist calls for interviews of the complainant, the respondent (the person accused) and witnesses, who are identified from the complainant's and respondent's accounts.

On the records side, it lists email and messaging review of the parties over the relevant date range, and the respondent's HR records: performance history, prior complaints and prior discipline. Prior complaints against the respondent in the HR system get their own item. It also asks for comparator data, meaning how similar situations were handled, and calendar records for any meetings or events mentioned in accounts. Claude asks the attorney whether the list fits.